Faster, more confident decisions are the stated aim of one expert network plugin for Claude, which says it supplies the primary intelligence needed to make them. The basis offered is that each response rests on experts who are named and verified, drawn from moderated conversations hosted by GLG. That claim appears in the Claude marketplace listing for the GLG plugin.